# Troubleshooting: an accepted MCP SEP is not moving to `final`

**Symptom.** A Standards Track Specification Enhancement Proposal (SEP) for the Model Context Protocol (MCP) has been accepted and has a reference implementation, but its status has not advanced to `final`.

**Likely cause.** If the SEP adds or alters observable protocol behavior, it is blocked until the conformance repository (github.com/modelcontextprotocol/conformance) is complete for it. Check each item.

*Is there a scenario with the right tags?* It must be tagged with the SEP number and must target the repository's draft spec-version tag. If nobody has written one, the task is open to anyone: the author, an SDK maintainer or another contributor.

*Does the scenario pass?* It has to pass when run against the SEP's reference implementation.

*Is `sep-NNNN.yaml` complete?* This traceability file must map all MUST, MUST NOT, SHOULD and SHOULD NOT statements from the Specification section. Each one points to a check ID or to a documented exclusion. Look for unmapped SHOULD statements, and for framework-gap exclusions that lack the required tracking issue. SEP-2484 defines the format and the process for disputes.

*Has the right person looked at it?* The sponsor, who is the Maintainer or Core Maintainer responsible for the SEP's status, confirms that the scenario exists and that the file covers every normative statement. Technical correctness of the scenario PR is reviewed by the conformance repository's maintainers.

**Related symptom: the rendered SEP page looks out of date.** In the modelcontextprotocol/modelcontextprotocol repository, run:

```bash
npm run check:seps
npm run generate:seps
```

`check:seps` verifies whether the rendered pages are current, and `generate:seps` renders the files into `docs/seps/`. To see what a completed proposal looks like, read SEP-2567, a Final Standards Track SEP.